Internal actions by counsel are not the same as facts of a dispute, and that difference decides where an item is recorded. When a hold is issued, the event is logged in `history.md`, counsel's running log, and it is usually not added to `chronology.md`, the advocacy-facing timeline. When the team's reserve recommendation memo is drafted, `history.md` is the only place it appears. Both examples come from the /chronology skill in the litigation-legal plugin, which Anthropic publishes in its GitHub repository anthropics/claude-for-legal.